**Mistakes to avoid when resending a conversation after tools run**

Trimming Claude's tool-calling response, dropping a result because its tool failed, or changing the tool list all depart from the procedure for Claude API client tools. Prior messages are preserved, and the response's `content` goes back verbatim in an `assistant` message. Each `tool_use` block in it needs a counterpart in the next `user` message, success or failure alike. That counterpart is a `tool_result` block, and the request carrying it repeats the original `tools`.